Mei manages a team that pushes many small fixups, such as typo corrections, and she sees a fresh review charge after many of them. Claude Approvals can reuse a classifier's earlier review or answer after a push when she writes a condition for that classifier under `reuse` in `.claude/approvals.yml`. The rule has to be enforced, not in observe mode.

```yaml
# under rules
  - purpose: "Small pushes can keep Claude's review."
    paths: ["src/**"]
    verdict: { claude: comments, seats: 2 }
    advisory: [claude/code_review]
    reuse:
      claude/code_review: "claude/diff <= same_intent"
```

The `claude/diff` classifier rates how much the pull request changed since an approval or an earlier answer, and this condition accepts `trivial` or `same_intent`. She writes the `reuse` key on every rule that matches the files. Some pushes can still get a new, billed review. When `claude/diff` gives no answer, a condition that reads it keeps nothing.